**I'm sketching a small admin tool in Go for the files our app has stored through Claude's Files API. Which operations does the SDK give me to build on?**

The Claude API Go SDK groups them under `client.Files`. `Upload` adds a file, and four more methods sit beside it: `List`, `Delete`, `Download` and `GetMetadata`. For an admin tool, that maps to a screen that lists files, a detail view built on a file's metadata, a download action and a remove action.

The method for adding a file is `Upload`, not `New` or `Create`. All of these are reached through `client.Files` with no beta header, because the Files API is out of beta, and that requires Go SDK 1.65.0 or later.